Two colleagues at a retail company compared their recurring headaches over lunch. Jonas, in marketing operations, spends each week assembling material for the same review meeting. Amara, on the legal team, keeps getting messages that ask what was decided on a similar matter before.

Claude Cowork, where a person briefs Claude on a task and comes back to results ready for review, applies to both jobs. In marketing ops, it can be used to run a weekly review that preps itself. In legal work, it can be used to answer fast questions on past decisions. Each use has a 15-minute tutorial. Jonas would take "Using Claude Cowork for marketing ops: run a weekly review that preps itself," and Amara would take "Using Claude Cowork for legal: answer fast questions on past decisions."